**I'm filling in the Request higher limits form for Claude Platform on AWS. Should I enter our daily token totals, cached reads included?**

Enter neither. The Claude Console form wants peak tokens per minute for **Input** and **Output**, and you omit cache-read tokens from **Input** because for most models they don't count toward input-token limits. Rough estimates are acceptable.

Those figures apply to each model selected in **Which models?**. When one model needs different numbers, put them in the field for your use case and reason, **What are you building, and why do you need higher limits?**. A need for a higher tier or spend cap belongs there too. Finish with **Expected monthly spend** as a whole number of US dollars and a single **Contact email** address.